**Key replacement in Enterprise Frontier Safeguards on Google Cloud**

Enterprise Frontier Safeguards (EFS) key replacement has two parts for a platform, meaning a company that serves Claude to its own customers through Claude Models on Google Cloud (Google managed). The platform creates another encryption key and then saves it the same way it saves a replacement bucket, a step done while signed in as an admin. EFS is in beta, which Google Cloud calls Preview. The old key has to keep working until it expires, since Anthropic needs it for data already stored.